Token-conscious Python code on Claude Opus 5 may look like the first call below, with thinking switched off. Claude Opus 5.6 can't disable thinking and rejects that setting with a 400 error, so the saving has to come from another control. The second call shows the migrated Messages API request, in which the effort level `low` does that job.

```python
# Claude Opus 5
client.messages.create(
    model="claude-opus-5",
    max_tokens=16000,
    thinking={"type": "disabled"},
    messages=[{"role": "user", "content": "..."}],
)

# Claude Opus 5.6
client.messages.create(
    model="claude-opus-5-6",
    max_tokens=16000,
    output_config={"effort": "low"},
    messages=[{"role": "user", "content": "..."}],
)
```